Activity Feed and results endpoint are the two Compliance API sources for Security posture, the page in claude.ai Organization settings that compares an organization's Claude settings with Anthropic's recommended security controls. The feed is the record over time: its activities show what changed, when it changed, and who made the change. The endpoint gives a control's result as it stands when the request is made, and its response contains no history. Both carry Security posture data only for eligible Claude Enterprise organizations.